**My shop gets most of its orders through chat. Can the Social Ads by OG plugin handle Facebook and Instagram ads that lead to a conversation, or only regular ones?**

Messaging ads are included. In the Social Ads by OG plugin for Claude, the `meta-ads` component covers Meta Ads on Facebook and Instagram, and its marketplace listing names click-to-WhatsApp, Messenger and Instagram Direct ads. The same component also deals with campaigns, ad sets, ads and Instagram post ads. Beyond the ads themselves, the listing mentions lead forms, audiences, pixels and conversions.